**"Background mode" toggle that users flip mid-chat** We'd like to insert the async-tools wait tool into `tools` only when a user turns on background jobs. Most chats never do. Any downside on the Claude Messages API?

There are two. Adding the wait tool (`wait_20261101`) partway through changes `tools`, and that invalidates the prompt cache. It can also affect thinking blocks from earlier in the conversation.

You avoid both by declaring the tool on the conversation's first request and keeping it on every later request that sends `tools`. The toggle can then live in your own code: async is decided per call, by whether you answer with `status: "running"`. Be ready to answer `wait` calls even in chats where nothing runs in the background. The model must be Claude Opus 4.8 or newer, because older models return a 400 error.